**I entered our OpenTelemetry collector in the Enterprise Admin Console. A developer asked me exactly what Claude Code sends there and where it goes. Is there somewhere they can look for themselves?**

They can run `/status` in Claude Code while signed in to your organization and read the **Telemetry** row. If you filled in the console's **OTLP endpoint** field, that row shows the host of your collector, marked `(set by your organization)`, together with the content that Claude Code sends. The row is useful to you as the administrator too, since your collector's host appearing there with that marker confirms the console's telemetry setting applied on the developer's computer.